The maintainer of an open-source charting library uses an AI assistant to propose fixes, then pastes each patch into her editor, makes a branch and pushes it by hand. She would like the assistant to handle those steps.

Claude Managed Agents (beta) fits here. With the GitHub MCP server (a Model Context Protocol server that supplies GitHub tools), an agent can create branches, commit changes and push them, which supports creating pull requests.

The agent definition declares the server by URL, with no token, and enables its tools. These are the relevant Python arguments to `client.beta.agents.create()`:

```python
mcp_servers=[{"type": "url", "name": "github", "url": "https://api.githubcopilot.com/mcp/"}],
tools=[{"type": "mcp_toolset", "mcp_server_name": "github"}],
```

She then mounts the library as a `github_repository` session resource with an `authorization_token`. Creating pull requests needs the `repo` scope. In a `limited` environment, the server's host must be in `allowed_hosts`, or `allow_mcp_servers` must be `true`.